An operations script at a parcel-delivery company searches a list of agents with `grep`, but it returns fragments: one matching line out of a multi-line JSON object. The author has also started drafting a loop to fetch further pages. The `ant` CLI for the Claude API handles both problems. List endpoints auto-paginate, so the loop isn't needed. For parsing, `--format jsonl` prints each item as a single line of JSON.

```bash
ant beta:agents list --format jsonl | grep "Routing"
ant beta:agents list --format jsonl | head -n 5
```

Because one line equals one item, `grep` returns each matching agent whole and `head` returns five complete agents. Agents are a beta resource, which is why the command carries the `beta:` prefix.